**Q: Tool names for accounts and entities in the Clear Street Studio connector for Claude?**

Every tool name in the Clear Street Studio connector starts with the prefix `studio-public-api.`. The account tools and the entity tools come in matching pairs, four on each side:

```
studio-public-api.get_account
studio-public-api.get_entity
studio-public-api.get_account_pnl_summary
studio-public-api.get_entity_pnl_summary
studio-public-api.fetch_account_activity
studio-public-api.fetch_entity_activity
studio-public-api.fetch_account_real_time_activity
studio-public-api.fetch_entity_real_time_activity
```

The four activity tools begin with `fetch_`, while the account, entity and P&L summary tools begin with `get_`. Two of the activity tools have `real_time` in their names, one for an account and one for an entity.